Hume AI, the voice AI company that uses Claude, encourages its customers to look beyond traditional metrics and to measure impact through the lens of user wellbeing. Anthropic's case study of the company says the tracking covers customer satisfaction and also how interactions affect users' overall experience over time.